A user who returns to a Claude Code cloud session after a long break and sends a new message may find that the session continues but its unpushed commits and changes are gone. In a self-hosted environment (public beta for Team and Enterprise plans), this happens when the runner released the session after it stayed idle past a configured number of minutes. The runner flag that sets this limit is `--release-idle-session-min`, as in `--release-idle-session-min 30`.